Every morning, a small script at a furniture design marketplace pokes a cloud bucket and posts "ok" in the team chat. The bucket is the company's customer-owned storage for Claude Platform, and the script exists because the developer had no other signal about its health. It tests the bucket from his side only.

Organization webhooks, which are in beta, report Anthropic's view. Two event types were added on November 23, 2026:

- `external_storage.failed` is sent when a bucket used as customer-owned storage fails Anthropic's daily check.
- `external_storage.recovered` is sent when that bucket passes again.

The developer can have his webhook handler open an alert on the first event and close it on the second. Since the check behind these events runs daily, they reflect that daily result and not the moment at which the bucket changed.